**Revoked Slack authorization for Claude Tag**

A revoked authorization is the likely cause when Claude Tag, the Claude app that answers `@Claude` mentions in Slack, stops responding across a whole workspace. Slack can revoke the Claude app's authorization for a workspace without any admin action and with no change on the Claude side. After that, mentions get neither a reaction nor a reply in any channel or direct message (DM) of that workspace. Reinstalling the app over the existing install restores the authorization. Uninstalling first is a mistake, since it deletes the workspace's Claude data.